Some members of an organization may fall outside every RBAC Group that appears in `rbac_group_order`. When Claude Code managed settings operate in `rbac_groups` mode, those members receive a default set of managed settings. Anthropic's beta organization API calls this resource the RBAC Group Default, and its path ends in `rbac_group_default`, under `/v1/organizations/claude_code/managed_settings/`.